A report with more visual density and stronger storytelling is the reason to go past 25 charts in an initiating-coverage report. The arithmetic is 25 required charts plus between zero and ten optional ones, so the total never falls below 25 or rises above 35, and adding any optional charts brings it into the 26 to 35 range. These counts are set by the Task 4 (Chart Generation) workflow of the initiating-coverage skill, an equity-research skill in the GitHub repository `anthropics/financial-services`.